An operator runs self-hosted Claude Managed Agents behind a model gateway, and not a single turn completes, whether the expected reply is one line or several pages. Where should the investigation begin? Before touching streaming or timeout settings, the operator confirms two things about the gateway: that its address is correct and that its credential is correct. The gateway's log is the next source of evidence, because it can reveal a refusal of part of the request.